**Worked example: reading the response of Update API Key**

A developer calls the Claude API's beta Update API Key endpoint, `POST /v1/organizations/api_keys/{api_key_id}`, and receives HTTP 200 with a `BetaAPIKey` object, the record that describes one API key:

```json
{
  "id": "apikey_01BcDeFgHjKmNpQrStUvWxYz",
  "created_at": "2024-10-30T23:58:27.427722Z",
  "created_by": {
    "id": "user_01WxYzAbCdEfGhJkMnPqRsTu",
    "type": "user"
  },
  "expires_at": "2024-10-30T23:58:27.427722Z",
  "key_type": "user",
  "name": "Developer Key",
  "partial_key_hint": "sk-ant-api03-R2D...igAA",
  "principal": {
    "type": "user_actor",
    "user_id": "user_01WxYzAbCdEfGhJkMnPqRsTu"
  },
  "scope": {
    "type": "workspace",
    "workspace_id": "wrkspc_01AbCdEfGhJkLmNpQrStUvWx"
  },
  "status": "active",
  "type": "api_key"
}
```

*What state is the key in?* The `status` field reads `"active"`. That is one of the three values a request may set through the `status` body parameter; the others are `"archived"` and `"inactive"`.

*Does this response show the full key?* It does not. The key appears only as `partial_key_hint`, which here is `sk-ant-api03-R2D...igAA`, a beginning and an ending with the middle left out.

*Where is the workspace ID?* It sits inside `scope`, which has `"type": "workspace"` and a `workspace_id`.

*Where do user IDs appear?* In two nested objects with different field names. `created_by` holds an `id` next to `"type": "user"`, while `principal` holds a `user_id` next to `"type": "user_actor"`. Both IDs are the same in this example.

*Which type field is which?* The top-level `type` is `"api_key"`, and the separate `key_type` field is `"user"`. The remaining top-level fields are `id`, `name` and the timestamps `created_at` and `expires_at`.